**What Apify calls its serverless programs**

Web scraping, automation and data processing are the three uses named for the serverless cloud programs on Apify. According to the listing of the Apify plugin in the Claude marketplace, such a program is called an Actor. The term also appears in the names of two of the plugin's skills, `apify-actor-development` and `apify-actorization`.